# How Claude Code Limited Subagent Fan-Out in July 2026

A subagent is an agent that Claude Code starts to carry out part of a task. Two releases in July 2026 set limits on how wide and how deep that delegation could go.

Width came first. Claude Code 2.1.217 (July 21, 2026) added a cap on subagents running at the same time, with a default of 20. Its purpose was to keep a single message from fanning out an unbounded number of background agents. The environment variable `CLAUDE_CODE_MAX_CONCURRENT_SUBAGENTS` overrode the default.

Depth changed twice in four days. Version 2.1.217 stopped subagents from spawning nested subagents by default and offered `CLAUDE_CODE_MAX_SUBAGENT_SPAWN_DEPTH` for allowing deeper nesting. Version 2.1.219 (July 24, 2026) then raised the default depth from 1 to 3. A person who wanted the flat behavior back could set the variable to 1, which disabled nesting:

```bash
CLAUDE_CODE_MAX_SUBAGENT_SPAWN_DEPTH=1 claude
```

Deeper trees also became visible to programs. From 2.1.219, stream-json output included subagents spawned at depth 2 or deeper when the `--forward-subagent-text` flag was set. Each one was keyed by the `tool_use` id of the Agent call that spawned it.

Dynamic workflows received a softer control in the same release. They began defaulting to a medium size guideline, meaning an aim of fewer than 15 agents. This guideline was advisory. It could be changed to another size, or to unrestricted, through the Dynamic workflow size row in `/config`. The new `workflowSizeGuideline` settings key set it from any settings file, and the `/config` row was hidden while a settings file did so.